Priya's checkout redesign cannot ship until the platform team finishes some work, and so far the arrangement exists only as a hallway promise. She wonders how to keep it from quietly sinking her date.

The roadmap-update skill in Anthropic's Product Management plugin gives specific advice for managing dependencies, the things a roadmap item is waiting on. Priya should list all of them explicitly in the roadmap and assign each an owner who is responsible for resolving it. Each one also gets a "need by" date, marking when the depending item needs it resolved, and a contingency plan for what to do if it slips.

Two further steps come with reasons. The skill says to build buffer around dependencies because they are the highest-risk items on any roadmap, and to flag those that cross team boundaries early because they require coordination. Her platform request is such a case.